`docker compose up -d`, run again on an existing stack, applies corrections made to `.env` in the development Compose setup of self-hosted Claude Managed Agents. Typical corrections are a fixed Claude API key in `ANTHROPIC_API_KEY` and a new Docker daemon socket path in `CMA_DOCKER_SOCKET`.

```bash
docker compose up -d
```

The terminal matters. Use the one kept for `docker compose`, where `ANTHROPIC_BASE_URL` is not set to `http://127.0.0.1:8400`. From a shell that has that value, Compose passes it to the server, and the server calls itself instead of the Claude API.